A ski resort will keep using a guest-messaging assistant next season, just without the extra safeguards program, and it won't be switching to a no-retention setup. The developer wants to preserve the resort's record and needs the order of operations.

Claude Platform ends Enterprise Frontier Safeguards (EFS) in three ordered steps for a customer who keeps their user profile and won't be served with zero data retention (ZDR):

1. Move the resort's traffic off EFS, through the workspace without EFS, still sending the user profile ID.
2. Remove the eligibility mark, either by turning off **EFS eligible** in the Claude Console or through the API.
3. Retrieve the user profile and look at `programs.efs`, which usually becomes `null` within seconds.

If the field holds a value after 10 minutes, the developer contacts the Anthropic account team. A separate approval of the resort's own application can also keep it populated.